Analysts at an energy consultancy work with very long reports. Their model menu offers some models in both a regular and a 1M-context form, and they keep picking the smaller one by mistake. The team's administrator has been sending reminder emails.

One setting in Claude Desktop on 3P replaces the emails. The boolean key `modelPrefer1mContext` (since version 1.28929.0), labeled "Use 1M wherever it's available", makes every model that offers 1M context show only its 1M option in the model picker.

Whether a model offers 1M depends on the setup. A model listed in `inferenceModels` offers it when its entry sets `supports1m`, which should be set only if the deployment accepts 1M-token context for that model:

```json
[{"name": "claude-sonnet-5", "supports1m": true}]
```

Without a list, a model offers 1M when the gateway's model list marks it.